The `file:` argument of `$client->files->upload()` in the Anthropic PHP SDK (0.43.0 or later, no beta header) accepts two kinds of value: an `Anthropic\Core\FileParam` object or a string. A raw handle returned by `fopen()` is neither, and passing one raises a `TypeError`. Uploading an opened file to the Claude Files API means wrapping the handle first:

```php
use Anthropic\Core\FileParam;

$file = $client->files->upload(
    file: FileParam::fromResource(fopen('upload_me.txt', 'r'), contentType: 'text/plain'),
);
```